**Comparison: Store Tools of the GoDaddy Plugin for Claude, by Object and Verb**

The GoDaddy plugin, listed in the Claude marketplace on claude.com, lets users find domains, explore products, set up email and manage their GoDaddy store from chat. Seventeen of its listed tools have `store` in their names. Each of these names starts with a verb and includes the object that it refers to, so the tools can be compared along both lines.

| Object | Create | Add | Archive |
|---|---|---|---|
| Collection | `create_store_collection` | `add_store_collection_products` | `archive_store_collection` |
| Product | `create_store_product`, `create_store_products` | `add_store_product_media`, `add_store_product_to_collections` | `archive_store_product` |
| Variant | `create_store_variant`, `create_store_variants`, `create_store_variant_price` | `add_store_variant_attribute_values` | `archive_store_variant`, `archive_store_variants` |
| Location | `create_store_location` | none listed | none listed |

Creation is the largest group, with seven tools, while adding and archiving have four each. Singular and plural forms do not run in parallel across the groups. Products and variants both have a singular and a plural creation tool, but among the archiving tools only variants have both forms: `archive_store_variant` and `archive_store_variants`.

Inventory falls outside the table because its two tools use different verbs. They are `adjust_store_inventory` and `commit_store_inventory`, and they bring the store group to its total of seventeen.